**Enabling or blocking R and package installs in the cloud**

Members on a Claude Team or Enterprise plan who want R, or want packages installed in the cloud for Claude Science, need an Owner to enable **Allow network egress**. Should **Domain allowlist** be **None**, it must also become **Package managers only**. Preventing package installs in the cloud takes two things instead: **Domain allowlist** set to **None**, and no package sites entered in **Additional allowed domains**. The Owner works from **Organization settings > Capabilities**.